**Design note: safe resource handling in a Go service on the Claude API**

This note records how our service, built on the Anthropic Go SDK, creates resources and enumerates them.

**Creating.** We call the beta method `client.Beta.Agents.New()`. It belongs to a group of create methods that the SDK retries sparingly to prevent duplicates. Exactly two conditions trigger a retry: the API answers 429 Too Many Requests, or no connection could be made and the request never left. A second resource is impossible in those cases, as the API did no processing.

All remaining errors reach our code without a retry, including responses marked `x-should-retry: true`. We will not wrap the call in a blind retry loop. When a server error occurs, or the connection drops or times out after sending, the resource might exist already, so the service checks for it before calling the method again.

**Listing.** List endpoints are paginated, and the SDK offers two styles, shown here for message batches. Jobs that want every item use the auto-paging iterator, which fetches pages as needed:

```go
iter := client.Messages.Batches.ListAutoPaging(ctx, anthropic.MessageBatchListParams{
	Limit: anthropic.Int(20),
})
for iter.Next() {
	batch := iter.Current()
	fmt.Println(batch.ID)
}
if err := iter.Err(); err != nil {
	return err
}
```

Jobs that act on one page at a time use `.List()`, which returns a single page, and advance by hand:

```go
page, err := client.Messages.Batches.List(ctx, anthropic.MessageBatchListParams{
	Limit: anthropic.Int(20),
})
for page != nil {
	for _, batch := range page.Data {
		fmt.Println(batch.ID)
	}
	page, err = page.GetNextPage()
}
if err != nil {
	return err
}
```

Both loops are followed by an error check: `iter.Err()` for the iterator and `err` for manual paging.